**Serving MCP clients that hold no secret**

A stolen access token remains usable up to its expiry, which is why an authorization server for the Model Context Protocol (MCP) should issue tokens with short lifetimes. The server also has two obligations toward clients that have no client secret: it must let them in, and it must rotate their refresh tokens. Its `token_endpoint_auth_methods_supported` metadata should include the value `none`. Clients without a secret are common in MCP and are known as public clients.